Blocking Claude Code's own Artifacts server, as of version 2.1.337, still works through `deniedMcpServers` or through the Artifacts setting of the user's organization. One control that previously could block it stopped doing so in that release. That control is `allowedMcpServers`, which Anthropic changed so that it does not block the Artifacts server anymore.